While building an internal dashboard, Priya wants a handful of organizations to check her table layout, not the whole list. Later, for the nightly sync, she is tempted to ask for 5000 at once so that she never has to make a second request.

In the Compliance API, the optional `limit` query parameter of `GET /v1/compliance/organizations` sets the maximum number of results in a response. It accepts a minimum of 1 and a maximum of 1000, and it defaults to 1000 when left out. For the layout test, Priya can ask for five:

```bash
curl "https://api.anthropic.com/v1/compliance/organizations?limit=5" \
    -H 'anthropic-version: 2026-10-21' \
    -H "Authorization: Bearer $ANTHROPIC_COMPLIANCE_API_KEY"
```

For the nightly sync, 5000 is outside the allowed range. Omitting `limit` already gives her the largest page, and any remaining organizations come through pagination with the `page` parameter.